**Paying upfront for confidence in a prompt**

Much greater confidence that a Claude prompt is reliable has a price: extra effort and expense at the start, beyond what a few manual trials would take. That investment goes into scoring the prompt and revising it according to objective data. The mechanism that does the scoring is an evaluation pipeline, the most demanding of the usual options after drafting a prompt.